**Repeating a key press up to 100 times**

Between 1 and 100 is the permitted range for the number of times a key press is repeated in the Claude Messages API's `computer` toolset, and the default count is 1. The count is set with `repeat`, a number that can be omitted or null. The key or key combination itself is named by the string `text`. Both fields belong to the `key` action's input type, `ComputerKeyInput`.

```
ComputerKeyInput
  text: string
  repeat: optional number or null    minimum: 1, maximum: 100
```